The team behind a translation service wants to know how many tokens one large subtitle job consumed, apart from everything else in the session. The job was a workflow run in Claude Managed Agents (beta): a program written by the agent, whose agents each worked in session threads.

The count comes from the thread list. The team lists the session's threads, keeps those carrying the run's `workflow_run_id`, and adds up the token counts in each thread's `usage`, skipping any thread that has no `usage`. The list is paginated, so each response's `next_page` goes back as `page` until `next_page` is `null` or missing. In the Python SDK the end value is `None`. A finished job can still be measured, because the list includes archived threads, which have the status `terminated`.